Reducing the amount of data scanned is the stated reason for filtering by the partition column first, one of three tips built into company data analysis skills generated with Anthropic's data plugin. The second is to add `LIMIT` while exploring large tables, and the third is to choose an aggregated table over the raw table when possible. All three are listed as Performance Tips in the template of the data-context-extractor skill, kept in the anthropics/knowledge-work-plugins repository.